# Worked example: a 500-file migration with a Claude Code dynamic workflow

A developer on a paid Claude Code plan faces a migration that touches 500 files. (On Pro, she would first turn on dynamic workflows from their row in `/config`.) A large migration is a typical workflow task, as are a codebase-wide audit or bug sweep, a research question whose sources need cross-checking, and a hard plan worth drafting from several independent angles.

**Picking the mechanism.** She compares scale first. Subagents, the workers Claude spawns, handle a few delegated tasks per turn, and skills operate at the same scale. An agent team amounts to a handful of long-running peer sessions. A dynamic workflow runs dozens to hundreds of agents per run, which suits the size of her job.

**Getting the script.** She does not write the orchestration herself. She describes the migration and asks Claude for a workflow. Claude writes a JavaScript script for that task, and the script orchestrates many subagents at once.

**Letting it run.** A runtime executes the script in the background, so her session remains responsive. Below the input box, the task panel shows a one-line summary of the run's progress. When she wants more detail, she focuses that line with the down arrow and expands it with Enter.

**Keeping the result.** The run does what she wanted, so she saves it as a command of her own. From then on, typing `/` offers her saved workflow in autocomplete next to bundled ones such as `/deep-research`.